The Meeting SDK Unreal Guide, part of the partner-built Zoom plugin for Claude, records a validation snapshot of the documentation for the Zoom Meeting SDK Unreal Engine wrapper. According to that snapshot, the docs coverage includes get-started, integrate, PKCE auth, error codes and a reference landing page. It also notes that the captured API reference is a single consolidated wrapper reference page.